A newly hired lawyer at a hardware distributor previously worked for a subscription software vendor, and he suspects that his old habits won't carry over. He wants a review tool that starts from what his new employer actually does.

Part 1 of the `cold-start-interview` skill, in Anthropic's product-legal plugin (GitHub repository anthropics/claude-for-legal), begins there. The part is titled "The company" and is budgeted at 3-4 minutes. Its opening question is "What does [your company] do?" The skill calls this "the single most important context," on the grounds that a SaaS vendor's playbook, a hardware distributor's playbook and a services firm's playbook are completely different. He reaches the question by running `/product-legal:cold-start-interview`, after the Part 0 questions about who uses the plugin, what is connected and the practice setting.